**Q: Which permissions does the Microsoft Graph consent link for Claude for Outlook ask for, and what does the link look like?**

Its `scope` parameter requests Mail.ReadWrite, Calendars.Read, People.Read and User.Read, each prefixed with `https://graph.microsoft.com/`, plus offline_access. The link uses the `https://login.microsoftonline.com/organizations/v2.0/adminconsent` endpoint with `client_id=c2995f31-11e7-4882-b7a7-ef9def0a0266` and `redirect_uri=https://pivot.claude.ai/auth/callback`. In full:

```
https://login.microsoftonline.com/organizations/v2.0/adminconsent?client_id=c2995f31-11e7-4882-b7a7-ef9def0a0266&scope=https://graph.microsoft.com/Mail.ReadWrite%20https://graph.microsoft.com/Calendars.Read%20https://graph.microsoft.com/People.Read%20https://graph.microsoft.com/User.Read%20offline_access&redirect_uri=https://pivot.claude.ai/auth/callback
```

A Global Admin opens this URL and clicks Accept. The claude-for-msft-365-install plugin's `/claude-for-msft-365-install:consent` command provides it, and it is needed only when deploying the Outlook manifest, whether or not `entra_sso` is on.